**When Claude Design content leaves a project's sharing settings**

A snapshot of a file from a Claude Design project becomes viewable outside that project's sharing settings once the project's content is published as a claude.ai artifact. The Claude Compliance API notes such a publication in its activity feed. In the response schema the object is named `DesignProjectArtifactPublished`, and its `type` is `design_project_artifact_published`, which can be passed as a filter:

```
GET /v1/compliance/activities?activity_types[]=design_project_artifact_published
```